**What actually clicks the button**

When a button gets clicked, text gets typed or a screenshot gets taken on Claude's behalf, it is the developer's infrastructure that performs the action. Claude's role is limited to issuing tool use requests, which name a tool and its inputs. The infrastructure translates each one into a real interaction with the computer. This division of labor is how Claude's computer use feature works, and it means Claude is never operating the machine directly.